**Q: Scott Wu: who is he, and what's his company?**

A: Scott Wu is the co-founder and CEO of Cognition, which Anthropic's Problem Solvers page describes as "the team behind the first AI software engineer." His background is in competitive programming, where he was world champion at 17. According to Anthropic, he spent years wondering whether AI would do what he could. Wu is one of six leaders featured on Problem Solvers, which presents unscripted conversations between founders building on Claude and the Anthropic engineers embedded in their work.